**Every summary wins, and every summary sounds alike**

A Claude summarization app could drift until all of its outputs share a single style while each one still beats the baseline in its own head-to-head comparison. A per-case pairwise judge has no way to notice, because the pattern only exists across cases. This failure is cross-case mode collapse. Where it is a real risk for the app, the eval should add a programmatic or set-level diversity metric next to the judge.